The growth-pulse skill in Anthropic's Small Business plugin flags a double-counting trap inside a single data source. According to the skill, the sales-by-customer summary returns both a parent summary row and a separate total row for the same customer. Claude is told to filter out rows marked as totals before ranking customers or computing concentration. Skipping that filter puts the same customer in the list twice and makes the concentration figure come out too high.